Two scripts are planned at a coffee subscription service. One only reports how Claude is configured in Slack, and the other updates channel instructions. The developer needs to know which credentials to request and from whom.

Both scripts call the Claude Tag API, a beta for Claude Enterprise organizations that manages Claude Tag, Claude as a teammate in Slack. It authenticates with an Enterprise Admin API key, which the organization's primary owner creates. The reporting script needs the `read:claude_tag` scope. The updating script needs `read:claude_tag` plus `write:claude_tag`.

Each request must also send `experimental-claude-tag-2026-10-21` in the beta header. The SDK and the `ant` CLI add it automatically, while hand-written HTTP requests must include it themselves.

The key belongs to the organization and keeps working after its creator leaves, so it should not be shared or checked into source control.